Haruka writes her Slack channel's instructions for Claude in Japanese. She used to hit the size limit long before her English-speaking colleagues did, so she trimmed sentences and guessed how much space was left.

The limit in Claude Tag was once measured in bytes. The Claude Code 2.1.290 release, dated October 5, 2026, changed the channel instructions limit to 8,192 characters instead of bytes, so that non-English text gets the same room as English text. The release also added a character count beside the Save button on the Configure page.

Haruka can restore the sentences she cut. She opens the channel's Configure page, edits the instructions, and watches the count beside Save to stay within 8,192 characters. Her Japanese instructions and a colleague's English ones are now measured by the same unit.